# Exercise: complete a Managed Agents webhook route in Python

**Background.** Claude Managed Agents can POST a signed notification, called a webhook, to your HTTPS endpoint when a resource changes state. The payload holds an event type and resource IDs.

**Task.** Using the Anthropic Python SDK and Flask, write a route that meets four requirements:

1. It rejects a delivery that fails verification.
2. It does nothing when an event arrives a second time.
3. It tells the user when a session reports `session.status_idled`.
4. It acknowledges every verified delivery.

**Solution.** The helper `notify_user` and the set `seen_event_ids` belong to your application.

```python
import anthropic
from flask import Flask, request

client = anthropic.Anthropic()
app = Flask(__name__)
seen_event_ids = set()


@app.route("/webhook", methods=["POST"])
def webhook():
    try:
        event = client.beta.webhooks.unwrap(
            request.get_data(as_text=True),
            headers=dict(request.headers),
        )
    except Exception:
        return "invalid signature", 400

    if event.id in seen_event_ids:
        return "", 204
    seen_event_ids.add(event.id)

    data = event.data
    match data.type:
        case "session.status_idled":
            session = client.beta.sessions.retrieve(data.session_id)
            notify_user(session)

    return "", 204
```

**Marking notes.** For the first requirement, `client.beta.webhooks.unwrap()` must receive the raw body and the headers exactly as they arrived. It checks the signature and hands back the parsed event, and the `except` branch turns a raised error into a 400 response.

The second requirement depends on the meaning of `event.id`. The ID is assigned per event, not per delivery, so a retry carries the same value and exits early with 204.

For the third, the event supplies only `data.session_id`. The call to `client.beta.sessions.retrieve()` loads the session itself, which is what the notification is built from.

The final `return "", 204` sits after the `match data.type:` block, so it also acknowledges event types that have no `case`.